Devon ships a desktop tool to an engineering firm whose staff use Windows. Each team contributed extensions, and once the list grew long, the agent failed to start on those machines. His stopgap was to trim the list by hand for each team. The tool uses the Claude Agent SDK for TypeScript and passes those extensions as `plugins`, and the launch command line grew with the number of plugins. Version 0.3.261 added a different delivery route:

```ts
pluginDelivery: 'initialize'
```

With this setting the SDK sends `plugins` over stdin, so the launch command line no longer grows with the plugin count. The change fixed Windows start failures with many plugins. Devon upgrades to 0.3.261 or later, adds the setting, and restores the full list.